**Q: For workspace API spend limits being added or removed, can I see whether it came through the console or the admin API?**

Read `request_source`. The Compliance API activities `workspace_spend_limit_created` and `workspace_spend_limit_deleted`, both returned by `GET /v1/compliance/activities`, carry this field with three possible values: `"admin_api"`, `"console"` and `"unspecified"`.

You won't always get a definite answer. The field is optional and nullable, so it may be absent, null or `"unspecified"`, and your code should cover those cases along with the two named origins. These activities concern workspace-level API spend limits. The Claude Code spend limit activities, whose types begin with `workspace_member_spend_limit_`, don't list a `request_source` field.